Before recommending a translation add-on to her colleagues, a university department administrator wants a complete inventory of the actions it offers in chat. A one-line description is not enough for the memo she is writing.

The Claude marketplace listing for the DeepL plugin supplies that inventory. It names 14 tools:

- `correct-text`
- `download-document`
- `get-custom-instruction`
- `get-document-status`
- `get-glossary-dictionary-entries`
- `get-glossary-info`
- `get-source-languages`
- `get-style-rule`
- `get-target-languages`
- `list-glossaries`
- `list-style-rules`
- `rephrase-text`
- `translate-text`
- `upload-document`

The names line up with the listing's description of the plugin, which covers translating text and entire documents across 100+ languages, rephrasing or correcting writing, and applying an organization's glossaries, style rules, and custom instructions. The administrator can copy these 14 DeepL tool names into her memo as the full list shown at claude.com/marketplace/plugins/deepl.